Kwame is writing gateway rules for a university department whose staff sign in to Claude Desktop with work accounts. He has been guessing which details about each person reach the gateway, and he wants to check.

Claude Desktop's gateway single sign-on uses the default scopes `openid profile email offline_access` when `scopes` is left unset. With those, the ID token that the LLM gateway receives carries the standard OpenID Connect (OIDC) claims `sub`, `email` and `name`. It also carries whatever the identity provider includes for the `profile` scope, so the full set depends on the provider.

To see exactly what is present, Kwame takes the `Authorization: Bearer` value that his gateway receives and base64-decodes its middle segment. Claude Desktop passes the token along unchanged, so the decoded claims are the ones the identity provider issued.